**A server that answers every bad request the same way**

Yuki operates a remote Model Context Protocol (MCP) server on the Streamable HTTP transport. Her handler returns one generic HTTP status for anything it cannot process, so client authors cannot tell an unsupported call from a badly formed one.

The 2026-07-28 revision of the MCP specification defined HTTP status codes for protocol errors on Streamable HTTP (SEP-2575). Servers MUST return:

- `404 Not Found` for a method they do not implement;
- `400 Bad Request` for a request that lacks a required `_meta` field;
- `400 Bad Request` for a request that needs a client capability that was not declared.

`_meta` is the metadata field in which every request in this revision carries its protocol version and client capabilities, under `io.modelcontextprotocol/protocolVersion` and `io.modelcontextprotocol/clientCapabilities`. Yuki splits her generic handler into these cases.